October 28, 2025 was the retirement date set for two Claude API model IDs, `claude-3-5-sonnet-20241022` and `claude-3-5-sonnet-20240620`. Developers using either one were advised to move to `claude-sonnet-4-5-20250929`, which is Claude Sonnet 4.5. The two affected IDs are the Claude Sonnet 3.5 models, and the notice deprecating them was published on August 13, 2025.